`stop_reason == "tool_use"` on a Claude API response signals that the model has asked for tools to be run. In the traditional tool calling loop from the Claude Cookbook, written with the Anthropic Python SDK, the first step in this branch is to save the assistant's full response in the conversation. Running the tools and adding their results comes only after that append.

```python
if response.stop_reason == "tool_use":
    messages.append({"role": "assistant", "content": response.content})
    tool_results = []
    # run the tools and fill tool_results next
```